A person using Claude on a phone can work with live connector apps in a conversation, yet won't find a side panel, a full-site view, or a way to open or pin those apps from Claude's navigation. Those features haven't reached Claude Mobile yet; their rollout covers the web and Claude Desktop, for accounts that have the new Claude experience. The underlying feature, interactive connectors, is open to every user across Claude for iOS/Android, Claude Desktop, Cowork and Claude.